The value `2026-10-21` appears in one header of the example curl request that adds a Workspace member through the Claude API, beside the `Content-Type` and `Authorization` headers:

```bash
-H 'Content-Type: application/json' \
-H 'anthropic-version: 2026-10-21' \
-H "Authorization: Bearer $ANTHROPIC_API_KEY"
```

That header is `anthropic-version`. Create Workspace Member (`POST /v1/organizations/workspaces/{workspace_id}/members`) defines it as an optional string, so it is not marked as required for this call.